**We're planning an air-gapped rollout of Claude Desktop. I figured we could leave auto-update at its default. Is that right, and who handles new versions if it isn't?**

You can't leave it on. In a third-party (3P) deployment of Claude Desktop, disabling auto-update is required for air-gapped environments. You do that by setting `disableAutoUpdates` to `true`, or by turning on the **Block auto-updates** switch in the admin console. On Linux the key doesn't stop updates of the standard package, so turn off Anthropic's apt repository there.

Once auto-update is off, delivering releases becomes your organization's job. Your IT team distributes each new version of Claude Desktop itself, through your MDM and on your own schedule.